**Logging the endpoint that a `FoundryBackend` calls**

*At startup our Java service prints the address that Claude traffic is sent to. Some environments set a base URL and others only set a resource. What do I print once we are on the SDK for API version `2026-10-21`?*

Print `baseUrl()`. In the Claude API Java SDK release that uses `2026-10-21`, the major version after v2, `FoundryBackend` no longer has `getBaseUrl()`. The method to call is `baseUrl()`, and it reports the URL that requests go to. Both of your setups are covered: you get the base URL you configured, or the one built from the resource. Expect the value to end in `/anthropic`.

```java
// v2
System.out.println(backend.getBaseUrl());

// SDK for 2026-10-21
System.out.println(backend.baseUrl());
```